**A fetched page on its way into a result**

A page retrieved from the web should reach Claude with its origin stated and its angle brackets escaped. Source code that Claude is editing, like anything else it must see unchanged, is the exception to escaping.

```python
# Application code (Python)
def wrap(text, origin, exact=False):
    if not exact:
        text = text.replace("<", "&lt;").replace(">", "&gt;")
    return f"{origin}\n{text}"
```

The function's output goes into the tool result. Both measures reduce prompt injection risk without eliminating it, and both are practices for async tools on the Claude Messages API.